**`ExecuteStatement`**

`ExecuteStatement` is the Amazon Redshift Data API action that submits a SQL string. It takes the connection fields (target, auth method and `Database`), the `Sql` text, optional `Parameters` written as name/value pairs and referenced in the SQL as `:name`, and a `StatementName` of at most 500 characters. The response includes a statement `Id` and returns only whichever of `ClusterIdentifier` or `WorkgroupName` was used to connect. The redshift-api skill in Anthropic's claude-tag-plugins repository shows a request with these fields:

```json
{
  "ClusterIdentifier": "my-cluster", "Database": "dev", "DbUser": "me",
  "Sql": "SELECT * FROM t WHERE id = :id",
  "Parameters": [{"name": "id", "value": "42"}],
  "StatementName": "lookup-t"
}
```